**Q: I assumed I could copy everything /draft-response produces and paste it to the customer. That's how Anthropic's customer-support plugin is meant to be used, isn't it?**

No, the last part of the output is for you alone. The skill's template ends with a block titled "Notes for You (internal — do not send)", placed after the draft response text. It has five entries:

- **Why this approach**: the rationale for tone and content choices.
- **Things to verify**: facts or commitments to confirm before sending.
- **Risk factors**: anything sensitive about the response.
- **Follow-up needed**: actions to take after sending.
- **Escalation note**: whether someone else should review the response first.

Leave these notes out of what the customer receives.